Basic RAG, sometimes called "Naive RAG", is the bare-bones form of Retrieval Augmented Generation, the technique that lets Claude use a corpus of documents when responding. The Claude Cookbook's Contextual Retrieval guide (September 2024) describes it in three steps. Documents are chunked by heading, so that each chunk contains only the content under one subheading. Each document is then embedded. Finally, cosine similarity retrieves the documents used to answer the query.